**New to this: what do I pip install so my worker can run tools from an MCP server?**

*I have a Python worker for a Claude Managed Agents self-hosted sandbox and only `anthropic` installed so far.*

Add the `mcp` extra and the MCP SDK itself:

```bash
pip install "anthropic[mcp]" "mcp>=1.24"
```

The Anthropic SDK includes client-side MCP helpers. They take the tools that a Model Context Protocol (MCP) server lists and convert them into the runnable tools that a self-hosted sandbox worker accepts. Those helpers need an MCP SDK installed alongside the Anthropic SDK, and the command above installs both for Python. Managed Agents is in beta on the Claude API and on Claude Platform on AWS.